**From ledger record to reporting period: a sequence in the Small Business plugin**

In Anthropic's Small Business plugin, a phrase like "this quarter" depends on the business's financial year end, the day and month on which its accounting year closes. The plugin's currency and locale rule implies the following order of events.

**First, the year end is obtained.** Two ledger connectors need care. Zoho Books `get_organization` returns `fiscal_year_start_month` alongside `country_code` and `currency_code`. That field counts months from zero, and the year end is the last day of the month before the index:

- `0` is January, giving 31 December.
- `3` is April, giving 31 March.
- `6` is July, giving 30 June.

NetSuite differs. The subsidiary record from `ns_getSubsidiaries` holds the country and base currency, while the financial year end comes from the accounting-period setup. If the connector does not expose it, the skill asks the owner.

**Next, periods are resolved.** "This quarter," "year to date," "FYTD" and "last financial year" are measured against `Financial year end`. The calendar year is used only if the owner says calendar. For the Zoho Books business with index `6`, the year ends on 30 June, so a request for "Q1" covers July to September.

**For the rest of the run, the dates are reused.** Financial-year dates are resolved once per run, not recalculated at each step.

**Finally, dates are written out.** In prose they match the convention of the owner's country, which is "14 March" for most of the world and "March 14" for the US. Filenames ignore that difference and use ISO `YYYY-MM-DD` everywhere.